SharedArrayBuffer errors and "DLL not found" errors both appear in the Zoom plugin's SDK troubleshooting table, in Anthropic's knowledge-work-plugins repository, and each is traced to something missing. For the SharedArrayBuffer error, the possible cause is missing headers, and the solution is to add COOP/COEP headers to the server. For "DLL not found", the possible cause is missing files, and the solution is to copy all DLLs from the SDK bin folder.